# Code review: a Python tool loop that drops progress updates

This change adds a status line to an agent that calls Claude Opus 5.5 through the Messages API with the Python SDK. The line shows progress updates, the short notes that Claude writes between tool calls for whoever is watching.

```python
response = client.beta.messages.create(
    model="claude-opus-5-5",
    max_tokens=16000,
    thinking={"type": "adaptive", "display": "updates"},
    betas=["thinking-display-updates-2026-08-18"],
    tools=tools,
    messages=messages,
)

kept = [b for b in response.content if b.type != "thinking"]
messages.append({"role": "assistant", "content": kept})
```

**Approved: the request.** Both required pieces are present. `thinking.display` is `"updates"`, and the `thinking-display-updates-2026-08-18` beta goes with the request. The feature is in beta on select models, and Claude Opus 5.5 is one of them.

**Change requested: the filter.** Each progress update arrives as its own thinking block, so `kept` removes every one of them from the history. Treat these blocks like any other thinking block and append the response whole:

```python
messages.append({"role": "assistant", "content": response.content})
```

The author's comment argued that the blocks are disposable once the status line has displayed them. That misses what the block carries. The text that the app can read is only a summary. Returning the block on the next request is what gives Claude Opus 5.5 the full note that it wrote.

**Change requested: the cost estimate.** The pull request estimates output cost from the length of the displayed strings. Billing doesn't follow the visible text: progress updates count as output tokens at their full length. Hiding the status line wouldn't lower that charge either, because it applies whether or not the app shows the updates.